Hana works in a very large repository and lets Claude Code act in auto mode, one of its permission modes. Requests used to pause noticeably. After an update they felt quicker, but when she asked Claude to throw away her experimental edits, the git command was held up.

Both effects trace to one change. Claude Code 2.1.329 (November 19, 2026) changed auto mode to run `git status` less often, so most requests wait less in large repositories. The accompanying caveat is that a git command that discards changes may be blocked until the working tree is checked. The working tree is the set of files checked out in her folder, uncommitted edits included.

For Hana, the block doesn't point to a broken setup. The command that discards her edits is waiting on that check of the working tree.